**Clio-derived tools and sensitive data in Claude model improvement**

Clio is Anthropic's work on privacy-preserving analysis tools, described at anthropic.com/research/clio. Anthropic uses tools and processes derived from that work to filter or obfuscate sensitive data in the chats and coding sessions that users allow to be used to help improve Claude. This protection applies to the consumer products: Claude Free, Pro and Max, and Claude Code when it is used with those accounts.